Dario handles infrastructure planning and wants to count how many of his company's Claude environments run on Anthropic's servers, on the company's own systems, or on someone's laptop. Until now he has guessed from what teammates tell him.

Environment activities in the Compliance API feed (`GET /v1/compliance/activities`), such as `environment_created` and `environment_deleted`, include a `config` object whose `type` is one of three values:

- `anthropic_cloud` is an environment hosted by Anthropic. The Claude API calls this type `cloud`, and Claude Code calls it a cloud environment.
- `byoc` is a self-hosted environment that runs on the customer's own infrastructure. The Claude API calls this type `self_hosted`.
- `bridge` represents a machine that the customer runs, such as a laptop.

Dario groups records by the `config` type. When he compares them with Claude API data, he maps `cloud` to `anthropic_cloud` and `self_hosted` to `byoc`.